**I want a "Connect Claude" link in account settings. The user is already logged in, so isn't a plain link enough?**

Being logged in doesn't prove the account is theirs. Someone can trick a browser into the wrong account, for example with an emailed sign-in link. If you attach Claude there, the user's future sign-ins land in that account.

In Sign in with Claude (beta), start the authorization request from a `POST` form instead of a link. Protect the form against cross-site request forgery (CSRF) with a token tied to the session. Display the account's verified email address on it so the user can see which account they are connecting, and block other sites from showing the form in a frame.